**My Claude agent definitions live in a one-off setup script. I figured that's the intended approach, since it's all API calls anyway. Is there something better?**

A setup script isn't the recommended route. For Claude Platform, the recommended way to maintain these resources is as version-controlled files, using the `ant apply` command of `ant`, Anthropic's CLI. Six kinds of resource are covered:

- agents
- environments
- skills
- memory stores
- vaults
- deployments

Instead of a script that makes API calls, you keep files in your repository, following the layout defined for each resource kind, and `ant apply` works from those. Files can refer to one another by path, and the command has a documented CI setup if you want it to run from a pipeline.